**If I publish a status page with project-artifact, my teammates can't see it until I share it, right?**

That's right. Anthropic's project-artifact plugin publishes the status page through the `Artifact` tool built into Claude Code, and the result is a page at an address of the form `claude.ai/code/artifact/...`. That page starts out private to you. When you want colleagues to read it, you share it yourself from the claude.ai viewer, and until you do so it remains yours alone.